`Anthropic.Aws` is one of four platform client namespaces in the Anthropic C# SDK for Claude, and its client class is `AnthropicAwsClient`. The remaining three pair up as follows: `Anthropic.Bedrock` has `AnthropicBedrockMantleClient`, `Anthropic.Vertex` has `AnthropicVertexClient`, and `Anthropic.Foundry` has `AnthropicFoundryClient`. The platform clients are delivered as separate NuGet packages. Only the Bedrock class includes the extra word `Mantle` in its name.

```csharp
using Anthropic.Aws;      // AnthropicAwsClient
using Anthropic.Bedrock;  // AnthropicBedrockMantleClient
using Anthropic.Vertex;   // AnthropicVertexClient
using Anthropic.Foundry;  // AnthropicFoundryClient
```